**Briefing: handler arguments in the Zoom Video SDK Windows delegate**

Several methods of `IZoomVideoSDKDelegate`, the callback interface of the Zoom Video SDK for Windows, pass the application a pointer whose type name ends in `Handler`. This briefing sets them beside the other callbacks in their groups, as declared in the Windows API reference of the partner-built Zoom plugin in Anthropic's knowledge-work-plugins repository.

*Recording.* `onCloudRecordingStatus` pairs a `RecordingStatus status` with an `IZoomVideoSDKRecordingConsentHandler* pHandler`. The group's other two members have no handler: `onUserRecordingConsent` takes an `IZoomVideoSDKUser* pUser`, and `onHostAskUnmute()` takes nothing.

*Camera control.* An incoming request appears in `onCameraControlRequestReceived`, which includes an `IZoomVideoSDKCameraControlRequestHandler*`. The outcome callback, `onCameraControlRequestResult`, holds the user and `bool isApproved`.

*Remote control.* `onRemoteControlRequestReceived` includes an `IZoomVideoSDKRemoteControlRequestHandler*`. It sits alongside `onRemoteControlStatus` and `onRemoteControlServiceInstallResult(bool bSuccess)`.

*Network.* `onProxySettingNotification` receives an `IZoomVideoSDKProxySettingHandler* handler`. The remaining network callbacks are `onProxyDetectComplete()`, `onUserVideoNetworkStatusChanged` and `onSSLCertVerifiedFailNotification`, the last with an `IZoomVideoSDKSSLCertificateInfo* info`.

*Devices.* No device callback carries a handler. The group passes plain values or no arguments:

```cpp
virtual void onMicSpeakerVolumeChanged(unsigned int micVolume,
                                      unsigned int speakerVolume) = 0;
virtual void onAudioDeviceStatusChanged(ZoomVideoSDKAudioDeviceType type,
                                       ZoomVideoSDKAudioDeviceStatus status) = 0;
virtual void onTestMicStatusChanged(ZoomVideoSDK_TESTMIC_STATUS status) = 0;
virtual void onSelectedAudioDeviceChanged() = 0;
virtual void onCameraListChanged() = 0;
```